**`POST /v1/memory_stores/{memory_store_id}/memories` on a full store**

`POST /v1/memory_stores/{memory_store_id}/memories` creates a memory at a given path in a Claude Managed Agents memory store (beta). The call fails when the store already holds 10,000 memories. Its SDK forms fail in the same way:

- Python and Ruby: `client.beta.memory_stores.memories.create()`
- TypeScript: `client.beta.memoryStores.memories.create()`
- Go: `client.Beta.MemoryStores.Memories.New()`

The agent has no way around the limit, because its file writes to unmapped paths fail too. Only new memories are blocked; whatever the store already contains stays readable and editable.